Yusuf manages releases for a warehouse-software team whose sign-off rules relax once the automated review comes back clean. He has a worry: a review turns clean when its serious findings are closed, and he wants to pick who holds that power.

Claude Approvals, in public beta for organizations on Team and Enterprise plans, lets him choose. Its prebuilt classifier `claude/code_review` tells a rule whether Code Review passed. The answer is `fail` when a review finished with an Important finding open and `pass` when it finished with none open, so closing the Important findings can turn `fail` into `pass`. That in turn makes a condition like this one true:

```yaml
if: "claude/code_review = pass"
```

To choose who can make that change, Yusuf names those people in the `findings` lists of his policy, which is written in `.claude/approvals.yml`.